Kenji, a junior analyst, asked two weeks ago to be given developer access in his company's Claude organization. Nothing about his account has changed, and he wonders whether anybody even saw the request. The IT administrator he messages first looks for role changes, finds none, and is no wiser.

The better record to search is `admin_request_resolved` in the Compliance API activity feed. It is written when a member's request for admin action, such as a request for the Developer role, is approved or dismissed. It is recorded even when the decision changed nothing else about the member, so a dismissal that left Kenji's role untouched still shows up.

```http
GET /v1/compliance/activities?activity_types[]=admin_request_resolved
```

The administrator should keep fetching pages until `has_more` is `false` before concluding that no decision was recorded.